A clinic director short on time asks whether the automated student walkthrough lets her cancel her own start-of-semester session. It does not. The `/ramp` skill in the legal-clinic plugin of Anthropic's claude-for-legal repository states that it does not replace the professor's orientation. The division of labor is explicit. `/ramp` covers procedures and tools, teaching the handbook the professor uploaded and walking students through the commands with practice exercises. The professor covers judgment, strategy, and "the things you only learn by watching someone good do it." The director can have students run `/legal-clinic:ramp` for the procedural material and keep her own session for those subjects.